After a station outage, a bike-share operator had an agent credit free minutes to thousands of affected riders, and a few riders got the credit twice. The job ran as a workflow run in Claude Managed Agents (beta). A workflow is a program the agent writes to run many agents and combine their results, and each of those agents works in its own session thread. One run can create more than one thread for the same piece of work, so the same credit call can reach the operator's tool more than once.

The fix belongs in the tool: any tool that a run's agents call should be safe to call twice. In the operator's own Python handler, the rider and outage form a key, and a repeat call changes nothing:

```python
def credit_rider(rider_id, outage_id, minutes):
    key = (rider_id, outage_id)
    if key in credited:
        return "already credited"
    add_minutes(rider_id, minutes)
    credited.add(key)
    return "credited"
```